**Batch integration and cell type annotation in the scVI-Tools skill bundle**

The scVI-Tools skill bundle, a single skill that brings deep learning-based single-cell analysis to Claude, covers both batch integration and cell type annotation. For batch integration it names two models, scVI and scArches. Cell type annotation is handled by a different pair, SCANVI and CellAssign. Each of the four comes with a step-by-step workflow, parameter tuning guidance and troubleshooting help.